Replacing the GitHub token of a deployment takes two edits with the Anthropic Terraform provider. A new value in `authorization_token_wo` goes unnoticed on its own, since Terraform keeps no copy to compare against. A companion number, which may start at any value and never travels to the API, has to change as well, and that change delivers the configured token to the API in place. The `anthropic_beta_deployment` resource calls this number `resources.github_repository.authorization_token_wo_version`.

```terraform
authorization_token_wo         = "<new-github-token>"
authorization_token_wo_version = 2 # previously 1
```